**My repo has four small services (TypeScript, C#, Java, Go), and each one needs Claude to answer in JSON matching a schema file. Is the schema a top-level request field, or do I have to learn four different spots?**

The spot is the same in all four. Structured outputs, the Claude API feature that makes a response follow your JSON schema, read a raw schema from the format inside the output config. Only the wrapper names differ between the Claude SDKs:

- **C#:** a `JsonOutputFormat` assigned to `Format` on an `OutputConfig`.
- **Java:** a `JsonOutputFormat` passed to `format(...)` on the `OutputConfig` builder.
- **Go:** an `anthropic.JSONOutputFormatParam` in the `Format` field of `anthropic.OutputConfigParam`.
- **TypeScript:** whatever `jsonSchemaOutputFormat()` returns, placed in `output_config.format`.

Watch the casing, because Go spells it `JSON` and adds `Param`, while C# and Java use `Json`.